**What do I import at the top of a two-way Claude Code channel server? I'm using Bun.**

A channel is an MCP server that pushes outside events into a Claude Code session, and a two-way one also gives Claude a reply tool. The complete `webhook.ts` example is a TypeScript script run by Bun, and it starts like this:

```ts
#!/usr/bin/env bun
import { Server } from '@modelcontextprotocol/sdk/server/index.js'
import { StdioServerTransport } from '@modelcontextprotocol/sdk/server/stdio.js'
import { ListToolsRequestSchema, CallToolRequestSchema } from '@modelcontextprotocol/sdk/types.js'
```

All three import lines point into `@modelcontextprotocol/sdk`. `Server` builds the MCP server, `StdioServerTransport` connects it to Claude Code, and the two schemas register the handlers that list and run the reply tool. Channels are in research preview, and Team and Enterprise organizations have to enable them explicitly.